**Troubleshooting guide: cost and accuracy problems after a Claude model upgrade**

Each symptom below is one that Anthropic reported or described in "Reducing cost and improving performance with Claude Platform" (September 2026). The first five came from its customer support benchmark.

**Every routing request was rejected by the API.** In the Opus 5.5 test, the cause was a retired thinking setting.

**Refunds that were owed were held back.** Contradictory refund rules led Opus 5.5 to withhold four refunds while asking the customer to confirm.

**A tool call never ran.** A manual scratchpad clashed with Opus 5.5's built-in thinking. On three tickets the call was written inside the reasoning and never executed.

**Order lookups doubled.** With Opus 5, the verification ritual "verify twice" repeated the lookup on every refund and wasted tokens.

**Searches multiplied.** With Opus 5, the emphasis booster "be maximally thorough" produced dozens of unneeded knowledge-base searches.

These are prompting anti-patterns. After migrating to a frontier model, Anthropic suggests starting in Claude Code with `/claude-api prompt-audit`, which scans prompts, skills and tool descriptions in the working directory, whether in Claude API application code or in configuration such as CLAUDE.md.

**Answers are slow, costly and no better.** Effort, the setting for how hard Claude works, may be too high. Over-thinking can degrade quality, since deliberation helps only while evidence remains to be found.

**Answers look complete but rest on partial information.** Effort may be too low, so Claude stops early, makes fewer tool calls and skips its own checks.

For a cost audit of an API application, use `/claude-api cost-optimize`. For an iterative, evaluation-driven search over cost and performance, use `/claude-api hillclimb`.